**Timeline: a customer quote passing through Claude for Manufacturing onboarding**

**Request (Step 2).** The `onboarding` skill of the Claude for Manufacturing plugin asks for a recent customer quote in its quoting and commercial group, alongside a standard supplier RFQ (request for quotation) package, standard supplier quality clauses and commercial terms, and a trade study or design memo. The plant setup group follows, asking for a shift calendar or pattern, a part master / routing export, machine classes, setup times or cutting data, and an approved supplier list.

**Routing.** Quotes and estimates go to Steps 9 and 10, which take the quote layout and, if stated, labor, burden and margin. The neighbouring files separate: RFQ packages, trade memos, NCRs (nonconformance reports) and 8D corrective action reports go to Step 9 for template structure; clause lists, T&Cs and approved supplier lists go to Step 8; quality manuals and certificates go to Steps 8 and 7 for standards and revisions, certificate expiry and processes.

**A tolerance appears.** The quote says "tolerance ±0.0005". The skill tells Claude not to treat this as a demonstrated capability, since neither vocabulary nor capability may come from a single document. Claude needs two consistent sources or must ask.

**A rate appears.** It goes into the internal rates section of the approval draft, shown once with its file: "labor rate 71.00/hr, from Q-2026-0412 quote.xlsx".

**The user answers.** Only a yes makes the rate confirmed, and it is written with the name of the person who said yes. If the user's answer contradicts the file, the answer is recorded and the contradiction is stated once with the file name, which helps a stale document get found.

**Setup summary.** The rate is not repeated. The quote's line says "supplied commercial rates (see the approval draft)".